If a developer's Claude Code work in one record involved two different Claude models, the Claude Code Analytics API shows two separate entries. Each names its model in `model` (for example `claude-opus-5`), reports `input`, `output`, `cache_read` and `cache_creation` under `tokens`, and carries an `estimated_cost` object. These entries make up the `model_breakdown` array. The Python loop below prints output tokens per model for a parsed record:

```python
for entry in record["model_breakdown"]:
    print(entry["model"], entry["tokens"]["output"])
```